**Looking up the organization behind a Claude API key**

A developer who holds a Claude API key and wants information about the organization that key is associated with can authenticate a request with that key and ask for the current organization. The Claude API's Organization endpoints provide this lookup under the name Get Current Organization. It uses the `GET` method and this path:

```
GET /v1/organizations/me
```